**I heard venture-backed startups can get extra Claude API credits through their investor. Is that true?**

Yes, with a condition on eligibility. The page for Claude Startups, Anthropic's program for early-stage founders building on Claude, says: "You may be eligible to receive up to $100K in additional API credits, claimed through your VC." Three details in that sentence matter. A startup "may be" eligible, so the credits are not guaranteed. The $100K figure is an upper limit. And the credits are claimed through the startup's VC, meaning its venture capital investor, so that firm is the route for the claim.